**Setting the context window for a gateway's model name**

A gateway may expose a model under an ID such as `claude-sonnet-latest` that Claude Code does not recognize. For unrecognized IDs beginning with `claude-`, the context window became configurable in the release of November 13, 2026, version 2.1.325. The variable that controls it is `CLAUDE_CODE_MAX_CONTEXT_TOKENS`, which that release extended to cover such IDs.